The error log of a farm-sensor ingestion project shows an odd split: a Go module from `go.example.com` downloads in the agent's sandbox, and then the checksum step returns a 404.

That pattern has a short fix in a Claude Managed Agents (beta) cloud environment with `limited` networking. The host is not among Anthropic's well-known public module hosts, but `proxy.golang.org` already has this version cached, so the lookup at `sum.golang.org` is the only failing part. The agent needs one command:

```bash
go env -w GONOSUMDB=go.example.com
```

Adding the host to `allowed_hosts` and setting `GOPRIVATE`, the steps for fetching from another host, can both be skipped. The command removes verification against `sum.golang.org`, so it is appropriate only for a trusted host. If the project also sets `GOPRIVATE` for some hosts, each of those hosts must appear in `GONOSUMDB` as well.